**Group connectors**

A group connector in Claude for Government is a connector (a link from Claude to an external service's Model Context Protocol server) that an administrator adds while editing the settings of one directory group. It does not always reach every member of that group. Only one group's settings apply to each person, and connectors are part of those settings, so someone who belongs to several groups gets the connector only when its group is the one that applies to them.